Panic spreads briefly through a small weather-alert company when a developer learns that an admin switched off event recording in Claude Console over the weekend. Months of history feed the team's change-timeline page, and he assumes all of it has been wiped.

The history is intact. The setting in question is the Compliance API, which records organization events in its Activity Feed. Turning the Compliance API off does not delete events that were already recorded. Once it is turned back on, recording resumes.

The fix is for an organization admin to turn the Compliance API on again in Claude Console. The loss is limited to the weekend itself: activity that wasn't recorded while the Compliance API was off can't be recovered later. The change to the setting and Access Transparency events are exceptions that are recorded even during the off period.